**My project came over from Claude for Government Web, but Claude ignores the project instructions I wrote. Did they get lost?**

Instructions on projects you created are copied by the import, but Claude won't follow them until you accept them. Open the project in Claude Desktop, and its page shows a notice that the instructions came from an import.

The notice gives you two ways to accept. **Review instructions** lets you edit and save them, and **Use as is** accepts them unchanged.

Claude Desktop versions earlier than 1.25927.0 follow imported instructions straight away, so advice based on those versions won't mention this step.